**Occasional slow starts with an unchanged output schema**

*We haven't touched our large JSON output schema in weeks, yet some Claude API requests take noticeably longer to begin. I thought compilation happened once per schema.*

It isn't limited to once. With structured outputs, the API compiles a JSON output schema before Claude runs, and for a large schema that step can add latency. Compilation can happen again for the very same schema, so it's a plausible cause of those slow starts even with no deploy. It also happens after any change to the schema, including an edit to a `description`. Check whether your code inserts variable text into descriptions, since each variation is a schema change, and leave room in your latency budget for a compile step.